**Q: I assumed that in Claude Code a crashed hook counts as "no objection". So why was my model switch blocked with `a PreModelSwitch hook failed before answering`?**

Claude Code doesn't read a missing verdict as approval. A PreModelSwitch hook has to approve a requested model switch, and when the hook run ends without a decision, the switch is blocked and the session stays on its current model. Two reasons describe this case:

```text
a PreModelSwitch hook failed before answering
PreModelSwitch hooks were cancelled (the control stream closed) before answering
```

In the first, a hook failed. In the second, the hooks were cancelled because the control stream closed. For either one, run `claude --debug` to find out what failed, then try the switch again.